**Per-user, per-team, and per-project memory stores**

Separate memory stores let one Claude Managed Agents agent configuration serve many audiences. A memory store (beta) is a collection of text documents that persists across sessions, and it is attached to a session at creation through the `resources` array. Create one store for each end user, team, or project, and keep sharing the single agent configuration among them. Lifecycle is another reason to separate memory: some content should outlive any individual session, and some should be archived on a schedule of its own.